**A drop in `cache_read_input_tokens`: the usual causes**

`cache_read_input_tokens` in a Messages API response's `usage` field reports how many tokens came from the prompt cache, and it normally grows with each turn of a cached conversation. When it is lower than on the previous turn, one of three things usually happened:

1. An earlier message in the conversation changed.
2. More than five minutes passed between requests, so the cache expired.
3. A single request added 20 or more content blocks.